**Q: I used to type "workflow" in my Claude Code prompt to kick off a dynamic workflow, and now nothing happens. What changed?**

The trigger keyword was renamed. Claude Code 2.1.160 changed the dynamic-workflow trigger keyword from `workflow` to `ultracode`, and the word "workflow" no longer triggers a run. To use the keyword, type `ultracode`; it is highlighted in violet in the prompt input. The keyword is not the only route, though. Asking for a dynamic workflow in your own words still works after the rename, so you can either include `ultracode` or simply describe the request.